Gareth administers agents for a property-management firm. He is happy for the maintenance agent to split a job among helpers, but he doesn't want it writing and launching its own multi-step programs, and he sees no need for it to consult a second model.

The `multiagent_20261001` type in Claude Managed Agents (beta) lets him decide each point separately. It has three members, each set to `type: "enabled"` or `type: "disabled"`: `advisor` (consulting another model; disabled by default), `subagents` (spawning session threads; enabled by default) and `workflows` (starting runs that follow an agent-written plan; enabled by default). Only `workflows` differs from what he wants.

```json
"multiagent": {
  "type": "multiagent_20261001",
  "workflows": {"type": "disabled"}
}
```

Every object that is sent needs its `type`. This goes in `POST /v1/agents` with the header `anthropic-beta: managed-agents-2026-04-01`.